Helen is a backend developer at an online furniture retailer whose infrastructure runs on Amazon's cloud. Management has chosen Claude Platform on AWS, and she has started sketching her own connection layer in Python because her installed library, version 0.100.0, has nothing made for it.

She can drop the sketch. The Anthropic Python SDK added an AWS client for Claude Platform on AWS in version 0.101.0, released on 2026-05-11. Her copy is one release too old to include it.

Helen upgrades to 0.101.0 or later and builds on the AWS client. It was a separate addition from the Bedrock Mantle client, which had arrived earlier in version 0.91.0 (2026-04-07). If she upgrades as far as 1.0.0 or beyond, she also needs to review the breaking changes of 1.0.0, which moved the client to httpx2.